On either supported cloud, `storage_verification_failed` signals that a check failed during the Admin API's activate request for External Storage (customer-owned storage, Enterprise Frontier Safeguards beta). Amazon S3 and Google Cloud Storage buckets both get a 400 error with this value in `error.details.error_code` and the problems in `error.details.failed_checks`. With Amazon S3, every problem is an object holding `check`, `role`, and `message`. Resolve all of them and call activate again, except for the `already_registered` check, which has a fix of its own.